The HyperFrames plugin, made by HeyGen and offered in the Claude plugin marketplace, covers several areas of video work according to HeyGen's listing. These are compositions, GSAP and runtime adapter animations, captions, voiceovers, audio-reactive visuals, and website-to-video capture, all for HyperFrames. The list follows HeyGen's short summary of the plugin, "Write HTML, render video."